So that the steps of a Westlaw Deep Research run appear with clear visual separation, Claude is instructed to write them as a markdown unordered list: each step sits on its own line, and every line starts with the prefix '- '. For clean rendering, the list also needs a blank line above it and a blank line below it. The value formatted this way is `research_plan`, and the instruction comes from the CoCounsel Legal plugin's `cocounsel-legal:deep-research` skill, where it applies during polling for completion.